**A matching job ID doesn't make output trustworthy**

Content that begins with an identifier your application assigned, such as `Job 12`, can look vouched for. The identifier only labels the work; what follows still came from a tool:

```json
{ "type": "tool_result", "tool_use_id": "toolu_01", "content": "Job 12: FAILED test_login" }
```

Treat such content as untrusted tool output. On the Claude Messages API this applies to the late results of async tools, the blocks delivered after a call's initial `running` answer.